A developer has just edited forty files of a classroom grading assistant to move it from the `anthropic` Python SDK 0.x to 1.x. The plan for finding leftovers is to click through the app by hand and wait for crashes.

Two automated checks do this better. First, byte-compile the upgraded code, replacing `<scope>` with the directory or files that were changed. This command must pass:

```bash
python -m compileall -q <scope>
```

Second, if the project has a type checker such as `pyright` or `mypy` configured, run it with 1.x installed. Nearly every missed call site is a type error on 1.x, so the output works as a list of remaining edits.

The test suite should also run, provided it works without credentials. Repeating the searches for old patterns helps too, and each remaining hit needs a reason, such as `httpx` use unrelated to the SDK.